Video Creation Skills, a Claude plugin for branded, narrated videos, supplies narration with a free local voice by default. Paid voices are also possible, but with a condition: the plugin uses them only after the user approves the cost. Its marketplace listing puts the rule in parentheses as "paid voices only after you approve the cost".